When a tenant of a co-working space reports that the room-booking assistant was slow, the Ruby developer greps log files for timestamps. The company's tracing dashboard shows every other service, but Claude calls are a gap in it.

OpenTelemetry export fills that gap. Launched in beta on October 14, 2026, it let developers trace Messages API requests and Claude Managed Agents sessions in their own observability platform. Spans, the units that make up a trace, come from two places. The Claude SDK emits them in Ruby, as well as in Python, TypeScript, C#, Go, Java, and PHP. Spans from the API need a setup step: adding an OpenTelemetry destination in the Claude Console. To see both sides of a slow booking, the developer uses the Ruby SDK's spans and adds that destination.